**Keep the structure, rewrite the details**

Pasting the same generic disclosure onto every deliverable gives readers very little, because it fails to describe the process you really followed. A fill-in template avoids the problem. The layout stays constant, and for each project you supply fresh answers about the tasks an AI tool such as Claude handled, the review you carried out, and the changes you made. This is how to reuse an AI diligence statement, the acknowledgment of AI's involvement and of your accountability for the final product.